To reserve a more capable model for high-stakes reviews in the Python Claude Agent SDK, let one flag select both the subagent's wording and its model alias. A strict level yields a "strict" reviewer on `opus`, and any other level yields a "balanced" reviewer on `sonnet`:

```python
is_strict = security_level == "strict"
agent = AgentDefinition(
    description="Security code reviewer",
    prompt=f"You are a {'strict' if is_strict else 'balanced'} security reviewer...",
    tools=["Read", "Grep", "Glob"],
    model="opus" if is_strict else "sonnet",
)
```

Wrapping this logic in a function that takes `security_level` and returns the definition gives a dynamic `AgentDefinition` factory.